A `SKILL.md` file, which holds the main instructions of an Agent Skill on Claude Platform, can mix prose, inline code and Markdown links in its body. This example for a custom PDF Skill gives a Python quick start built on `pdfplumber` and then links to a more specialized file bundled in the same Skill:

````markdown
# PDF Processing

## Quick start

Use pdfplumber to extract text from PDFs:

```python
import pdfplumber

with pdfplumber.open("document.pdf") as pdf:
    text = pdf.pages[0].extract_text()
```

For advanced form filling, see [FORMS.md](FORMS.md).
````

The snippet covers text extraction, while the last line sends Claude to the form-filling guide.